AnythingMCP, a plugin in the Claude marketplace, lets users bring their own API in addition to its ready-made connectors. The user pastes one of five things: an OpenAPI/Swagger URL, a WSDL, a GraphQL endpoint, a Postman collection or a database connection string. From that input AnythingMCP generates the tools Claude will use, together with their schemas and auth. According to its listing, this works with REST, SOAP, GraphQL, PostgreSQL, MySQL and SQL Server.